`@anthropic-ai/sdk`, the TypeScript SDK for the Claude API, offers two ways to optimize cost. One is prompt caching, which makes context cheaper when it recurs across requests; its automatic form needs only a top-level `cache_control: { type: "ephemeral" }` on `client.messages.create`. The other is token counting with `client.messages.countTokens`, which reports how many input tokens a request holds before that request goes out. Caching lowers the bill for repeated input, while counting tells you what the input is likely to cost.